A booking form might need a yes-or-no confirmation, a fixed choice of rooms and an insurance option that starts switched off. A Model Context Protocol (MCP) server on version 2026-07-28 describes each as a property of an object schema: a `boolean`, a `string` with an `enum`, and a `boolean` with `"default": false`. The room choice looks like this:

```json
"roomType": {
  "type": "string",
  "enum": ["sea view", "city view", "garden view"],
  "description": "Preferred room type at hotel"
}
```

Mandatory fields are listed in an array, as in `"required": ["confirmBooking"]`. The server sends this schema in a form-mode `elicitation/create` request, under the name `requestedSchema`.